**Before I ship prompt caching on the Claude API, what's the one gotcha most likely to bite me?**

Caching is a prefix match. If a single byte differs at any point in the prefix, everything after that point is invalidated, however much of the later text is unchanged. A `Date.now()` value or a UUID near the start of a long system prompt is enough to do it on every call.

You can check from TypeScript by reading the usage field that counts tokens served from cache:

```typescript
console.log(response.usage.cache_read_input_tokens);
```

A zero across repeated requests that should share an identical prefix tells you something in that prefix is changing. The rule holds whether `cache_control` is at the top level of the request or on a content block.